`CLAUDE_CODE_SUBAGENT_PROMPT_CACHE_TTL` (Claude Code v2.1.242 or later) picks the prompt cache time to live, `5m` or `1h`, for requests outside the main conversation, and it has a defined rank among related controls. It takes precedence over the `subagentPromptCacheTtl` setting. It also takes precedence over the `ENABLE_PROMPT_CACHING_1H` variable. It yields to `FORCE_PROMPT_CACHING_5M`, which overrides whatever value it holds.